**Checklist please: all IAM grants for Managed Agents scheduled deployments on Claude Platform on AWS.**

Each run of a scheduled deployment (beta) creates its session as the IAM role named in the agent's `execution_identity`. Grants go in three places:

1. **The role's trust policy:** allow the service principal `aws-external-anthropic.amazonaws.com` to call `sts:AssumeRole` and `sts:SetSourceIdentity`.
2. **The role's permissions:** allow `aws-external-anthropic:CreateSession`, `sts:GetWebIdentityToken` and `sts:TagGetWebIdentityToken`.
3. **The caller's permissions:** whichever IAM principal sets the role on the agent needs `iam:PassRole` on that role.

No managed policy grants `iam:PassRole`, so you have to add the third item yourself. The role must be in the same AWS account.